**What was it like to track an order or get a ticket through StubHub support before the Claude chatbot?**

It was slow, according to Timothy Addison, Engineering Org Chief of Staff at StubHub. In Anthropic's case study he said: "Our chatbot helps customers track orders, get event updates, and access tickets before events. These tasks previously took 20 minutes and required multiple calls." The chatbot he describes is StubHub's Claude-powered virtual assistant. Timing matters for these three tasks because, as the case study notes, StubHub customers who contact support are often just hours or minutes away from their event.